A connector in Claude gives it access to a tool a team already uses, Google Drive for example. With the connector in place, Claude can search and read the policies and templates stored in that tool, working with the same permissions the user has. Files do not need to be uploaded one at a time. For actions such as changing a record, Claude asks for the user's approval first, depending on the permission setting the user has.